Forty lines of shell in a campus radio station's playlist script exist only to compute an AWS request signature by hand before asking Claude for a show intro.

curl can do that signing itself when calling Claude on Amazon Bedrock's `bedrock-runtime` endpoint. For `us-west-2`, the option `--aws-sigv4 "aws:amz:us-west-2:bedrock"` signs the request, and `-u` supplies the access key ID and secret key joined by a colon. Two headers are added: `x-amz-security-token` holds the session token, and `content-type` declares JSON.

```bash
curl https://bedrock-runtime.us-west-2.amazonaws.com/model/us.anthropic.claude-opus-5-6/invoke \
  --aws-sigv4 "aws:amz:us-west-2:bedrock" \
  -u "$AWS_ACCESS_KEY_ID:$AWS_SECRET_ACCESS_KEY" \
  -H "x-amz-security-token: $AWS_SESSION_TOKEN" \
  -H "content-type: application/json" \
  -d '{
    "anthropic_version": "bedrock-2023-05-31",
    "max_tokens": 1024,
    "messages": [{"role": "user", "content": "Write a short intro for a jazz hour."}]
  }'
```

The call goes to the InvokeModel API with the US regional model ID `us.anthropic.claude-opus-5-6`. Running `aws sts get-caller-identity` beforehand confirms that the AWS credentials work.